# Scenario: the tunnel CA fingerprint came back unchanged

An operator runs a Claude Enterprise MCP tunnel on Docker Compose, with a first host and two added hosts. No certificate was supplied at deployment, so the setup component made the certificate authority (CA). Midway through replacing it, she prints the CA fingerprint a second time and finds the value she recorded at the outset.

An identical fingerprint rules out any revocation. She checks the procedure's conditions, which on Docker Compose means that the `setup` service and `.env` match the reference deployment, apart from her own values, forward proxy lines and any `COMPOSE_PROJECT_NAME` line. She then restarts at the deletion, which can't be undone and must be followed by setup right away:

```bash
sudo rm data/ca.crt data/ca.key
```

Running setup prompts for a setup token. Hers is still unrevoked, since the token is kept until the tool-call test passes.

With setup finished and the certificate check printing `OK`, she watches the proxy from the deployment directory:

```bash
docker compose logs --since 1h mcp-proxy
```

Only a `TLS certificate reloaded` line timed after the latest setup run counts. Had none shown within 2 minutes, she would have created the proxy and tunnel client containers again. The line appears, and she copies the new certificate to both added hosts.

This time the fingerprint differs. She confirms that each added host has the new server certificate (on Helm, the equivalent wait is for the last old pod to go) and tests the tunnel with a tool call. It passes, so an Owner revokes the old CA and, under **Setup tokens**, each not-yet-revoked token obtained for the job. A Helm install would also need any `tunnel-setup` Secret deleted.